**Where does the stored conversation live?**

A developer drawing an architecture sketch for a podcast-scripting tool notices that later turns upload only new messages. The earlier ones must be held somewhere, and she wants to label where and for how long.

The tool uses message threads, the Messages API beta (`thread` parameter, header `message-threads-2026-08-12`). The API keeps each thread in memory, encrypted under a server-managed key, and never writes it to durable storage. Deletion happens no more than 1 hour after the thread was last used. That hour is an upper bound, so the tool should be ready to resend the full conversation whenever a continue request returns `thread_not_found`.

Message threads are not eligible for zero data retention (ZDR). That status applies to threads themselves: using them has no effect on the use of other ZDR eligible features.